An `ANTHROPIC_API_KEY` variable in your shell or in your settings has to be removed before launching Claude Code if you plan to evaluate `/code-review` against past bugs. The reason is that the command for this job, `/eval-builder`, works with a Claude subscription and doesn't support API keys. The public beta also sets a minimum version of Claude Code v2.1.346. One subscription exception applies: when an organization has HIPAA enabled, `/eval-builder` isn't available to it.